**Estimating the cost of retries after refusals**

When projecting costs for an application that retries refused turns on a second model, don't assume each retry is credited. Consider a turn that paused at `max_tokens`, was resumed, and was then refused. That refusal never includes a resumption token. Under the Claude API's Resumable Messages beta, starting over on another model without a token receives no fallback credit.